Priya, a postdoctoral immunologist, opened one of the files in the Bio-Research plugin and found `~~literature` where she expected the name of a search engine. She wondered whether something had failed to install.

Nothing was broken. In the Bio-Research plugin, which lives in the `bio-research` folder of Anthropic's `anthropics/knowledge-work-plugins` GitHub repository, plugin files write `~~category` as a placeholder. The two tildes are followed by the name of a category of tool, and the placeholder stands for whatever tool the user has connected in that category. So `~~literature` does not name one product. It might mean PubMed, bioRxiv, or any other literature source that has an MCP server, the kind of integration through which the plugin reaches its data sources and tools. Whichever literature source Priya connects is the one that `~~literature` refers to.